After replacing the all-in-one worker with her own job loop, a developer at a design studio finds that the session's skills are no longer in the working directory. She has started copying folders in with a shell script.

The full self-hosted worker in the Anthropic TypeScript SDK (beta) sets skills up for each managed-agents session. In a hand-written loop she calls `setupSkills(ctx)` from the Node-only module `@anthropic-ai/sdk/tools/agent-toolset/node`. It takes an `AgentToolContext`, downloads the session's skills into `{workdir}/skills/<name>/`, and resolves to a cleanup function.

```ts
const ctx: AgentToolContext = { workdir: '/workspace', client, sessionId: work.data.id };
const cleanupSkills = await setupSkills(ctx);
try {
  for await (const call of sessionClient.beta.sessions.events.toolRunner(work.data.id, {
    tools: [myCustomTool],
  })) {
    console.log(call.name);
  }
} finally {
  await cleanupSkills();
}
```

`work` is the claimed item and `sessionClient` is `client.withOptions({ authToken: environmentKey })`. Awaiting the cleanup in `finally` runs it after the session tool runner loop, even if that loop throws.